**Briefing: the bid comparison page in Claude for Manufacturing**

When the supplier-quote-request skill of the Claude for Manufacturing plugin compares supplier bids, it saves the result as an internal page at `sourcing-output/bid-comparison.html`. There is one file, saved over the last run's, and its title carries the event reference. The reply names the path. Where no file can be written, the skill tells Claude to print the whole comparison in the reply, keeping the page's order.

That order has five parts.

1. The provisional recommendation comes first, giving the bid, the reason, the main tradeoff and every requirement still open before an award.
2. The next step follows, put as a question.
3. The comparison table appears for each quantity break, with a Readiness column showing whether a bid is *ready for buyer review* or *provisional*.
4. Draft supplier emails come next, not sent.
5. Detail closes the page. It may be collapsed but is never removed, and it holds the per-prerequisite readiness evidence, the figures block and calculations, the bid records summary and the sources.

The fourth part is treated differently from the fifth. Draft emails are always expanded and never placed inside a collapsed section. Each supplier gets one card showing the supplier, the recipient or `[recipient: not on file]`, the subject, the full body, and the draft's HELD or SENDABLE status.

Using the page commits the buyer to nothing. The skill's phrase is "Looking is not choosing." A buyer who views an option, switches a quantity break on a page, or says which option to discuss next has sent nothing, placed nothing and recorded no selection. If the comparison is revised, the earlier one stays recoverable, and the revision never overwrites a recorded decision.